**gVisor for Claude Code and Agent SDK containers**

gVisor is an isolation technology that intercepts system calls in userspace before they reach the host kernel. It implements its own compatibility layer, which handles most syscalls without involving the real kernel. The weakness it addresses belongs to standard containers. When Claude Code or an Agent SDK application runs in one, the container shares the host kernel, and each system call made inside goes directly to the kernel that runs the host. A vulnerability in that kernel could therefore allow container escape.